An inline literature map is an argument diagram that Claude draws in the middle of a conversation after reading a stack of research papers. It has three parts. Clusters group the papers by the claim they make. Tension lines connect camps that disagree with one another. A panel for each cluster describes what that camp is missing. The map appears directly in the chat, so a researcher can look at the structure of the debate while still working through the set of papers.